**Q: I run operations at a small plant and saw something called Claude for Manufacturing. What is it for?**

A: Claude for Manufacturing is the manufacturing plugin listed on the claude.com plugin marketplace. It is a set of skills built around day-to-day plant work, which its listing calls "the work a plant actually runs on." Five jobs are named: joining the plant's exports and systems into one dataset, quoting make-to-order jobs from drawings, writing nonconformances and 8Ds (eight-discipline problem-solving reports), diagnosing breakdowns, and reporting the morning numbers. For an operations lead, that covers data preparation, quoting, quality paperwork, maintenance and daily reporting in a single plugin.